**Question: My service uses `AsyncAnthropic`. When uploading to the Claude Files API, must I open and read the file myself first?**

You don't have to. Hand the Python SDK a `pathlib.Path`, or any `PathLike`, as the `file` argument. The SDK reads the path for you, and that form is async-safe with `AsyncAnthropic`.

The `file` argument of `client.files.upload()` takes three forms in all: a `(filename, content, content_type)` tuple, an open binary file object, or a path. With the synchronous client they look like this:

```python
import anthropic
from pathlib import Path

client = anthropic.Anthropic()

client.files.upload(file=("notes.pdf", open("notes.pdf", "rb"), "application/pdf"))
client.files.upload(file=open("notes.pdf", "rb"))
client.files.upload(file=Path("notes.pdf"))
```

The tuple lets you state the filename and content type explicitly. Using `client.files` with no beta header needs SDK 0.124.0 or later.